Claude's responses can be displayed in either "Anthropic Serif" or "Anthropic Sans" in the refreshed look on Claude for iOS. To pick between them, open the side menu, tap the gear (or your initials or photo), and tap "Appearance" in Settings. The option that holds the two fonts is "Response font." If you don't see Appearance, look for that option on the main Settings list instead.